**How can I confirm where my secret will be substituted?**

*I inherited a few vault credentials for Claude Managed Agents, some created with half-filled settings. Must I work out the defaults by hand?*

Read them from the API response. For an environment-variable credential, the response always returns both `injection_location` fields, `header` and `body`, with their resolved values. These tell you whether the real secret replaces the sandbox's placeholder in request headers, in the body, or in both.

A credential created with only `{"header": true}` comes back as:

```json
"injection_location": { "header": true, "body": false }
```

One created through the API with the field omitted shows both as `true`. The same check works after an update, where fields merge individually and the response shows the combined result.